**Q: Put a CLAUDE.md in app/api. When does Claude Code load it?**

A: It loads on demand. A CLAUDE.md in a subdirectory below the folder where you started the Claude Code session is not read at session start. Your `app/api/CLAUDE.md` loads when Claude reads a file under `app/api`.

Anthropic rates the context cost as low, since the file only consumes context while that subdirectory is being worked on. One caveat applies to long sessions: when Claude Code compacts the conversation, the subdirectory file is lost until that subdirectory is touched again. Path-scoped rules, which load only for matching files, share this compaction behavior.